Does code inside the agent's sandbox update an agent, create a session, change an environment or deployment, save credentials to a vault through the API, or redeem a fallback credit? A yes to any of these means the code deserves review, provided the cloud sandbox has `limited` networking and `allowed_hosts` lets it reach `api.anthropic.com`. All of these activities are among those touched by the Claude API restrictions in limited sandboxes, which belong to the Claude Managed Agents beta.